**I've got a few hundred modules to audit. Having one Claude Managed Agents agent grind through them serially seems wrong. What's the fan-out mechanism?**

Look at dynamic workflows. These are programs that an agent writes to run many agents in the background and combine their results. The agent is the author of the program, so for your audit it could write one that spreads the modules over many agents and merges their findings.

Dynamic workflows belong to multiagent orchestration, the Claude Managed Agents feature that lets a session's agent hand work to other agents. The handoff can be to subagents or through workflows. The same feature also lets the session's agent consult an advisor model.